The NVIDIA BioNeMo Agent Toolkit plugin contains 40 skills. Its listing in the Claude plugin marketplace on claude.com calls them NVIDIA BioNeMo skills and gives biomolecular research as their purpose. All 40 belong to this one plugin, whose maker is NVIDIA BioNeMo.